A general counsel reads only the opening summary of most memos. Her concern is that an issue rated serious last week could come back in a drafting memo sounding routine, and she would have no way to notice.

The `/policy-redraft` skill in the regulatory-legal plugin of Anthropic's claude-for-legal repository has a severity floor for this case. If the upstream gap, meaning the gap handed over for drafting, is rated 🔴 or 🟠, the Bottom line of the Policy Redraft Memo carries that same severity. The skill's stated reason is that "Silent demotion is a contradiction a reviewing lawyer cannot see."

For the underlying rule, the skill refers to the `## Cross-skill severity floor` heading in the plugin's CLAUDE.md configuration file.